**Windows-MCP: a bridge between language models and Windows**

Windows-MCP is an open-source project listed as a plugin in the Claude marketplace, at claude.com/marketplace/plugins/windows-mcp. Its listing sums it up in one line: "MCP Server that enables Claude to interact with Windows OS." In this role the MCP server sits between a large language model (LLM) and the Windows operating system, so that an AI agent built on the model can carry out tasks on Windows.

The listing names four kinds of task and notes that there are more: file navigation, application control, UI interaction and QA testing. UI stands for user interface, and QA stands for quality assurance.

Two features described in the listing explain how the project approaches this work. The first is native integration with Windows. Windows-MCP is said to interact natively with Windows UI elements, to open applications, to control windows and to simulate user input.

The second concerns the choice of model. Under the heading "Use Any LLM (Vision Optional)", the listing states that Windows-MCP does not rely on traditional computer vision techniques or on fine-tuned models. It works with any LLM, and the listing credits this with reducing complexity and setup time. Although the marketplace summary presents the server as a way for Claude to work with Windows, the project by its own description is not limited to one model.